Before editing any Claude Tag settings over an unexplained failure to start, try once more by mentioning Claude in the Slack thread where it occurred. Failures without a named cause tend to be temporary, and a second mention is normally enough. Should the next attempt return a more precise message, follow the fix for that one. The generic wording, which Claude uses when no specific error fits, is "Something went wrong starting a session. Try again in a moment."